**Steering a Claude tool call through the prompt**

Picture a travel assistant that should reason about a question and then call `get_weather`. Forcing the call with `any` or `tool` won't give Claude the chance to think first. The approach for the Claude API is to write the condition into the prompt, for instance "Call `get_weather` when the user asks about conditions in a city." If the input or the answer must match a guaranteed shape, add strict tool use or structured outputs. The `tool_choice` value that goes with this approach is `auto`.